Devon is a freelance designer who has been asked to deliver a set of email layouts to a client by Friday. He is wary of tools that let him design for free and then ask him to register before he can download the finished files. He also wants help checking the work, in addition to designing it.

The Claude marketplace listing for the Email Template Design – Automations.app plugin answers both concerns. It states, "No account is required to create or export HTML," so Devon can make the templates and take the HTML away without signing up. The plugin includes 13 skills, and they span template design, accessibility, QA and export. That range takes him from the first layout through accessibility and quality checks to packaging the files for his client.